Per-user, per-day activity in the Claude platform's beta organization Analytics API is reported in separate objects by product. What one user did in Claude Design on one day appears in `BetaAnalyticsDesignMetrics`. That user's Cowork activity for the day appears in `BetaAnalyticsCoworkMetrics`. Their core Claude Code activity for the day is held in `BetaAnalyticsCoreCodeMetrics`. These three are among the API's per-user daily metric objects, not the complete list.